The owner of a small fabrication shop has a drawing file and a list of quantities, but no ERP connected, and he wants quotes from suppliers. The supplier-quote-request skill in the Claude for Manufacturing plugin (anthropics/claude-plugins-official) runs on an uploaded drawing and pasted quantities with no connector. Without the ERP, which is NetSuite or Infor M3, there is no item-master revision to check the drawing against, so the revision comparison cannot clear. Claude reports the revision as unverified and treats the package as blocked until someone confirms it. It asks him for usage volumes directly. Supplier candidates come only from the approved table in the Plant context, listed by ID, and Claude asks for names where they are missing.